**Decision guide: acting on a validate-data rating**

The `/validate-data` command in Anthropic's Data Analyst plugin ends its review of an analysis with a rating on a three-level confidence scale. Each rating points to a different next move.

If the rating is "Ready to share", the method is sound, the calculations were verified and the caveats are noted. Minor suggestions may remain, but nothing blocks sharing.

If the rating is "Share with noted caveats", the analysis is largely correct but carries specific limitations or assumptions that must be communicated to stakeholders. The skill lists the required caveats. The report template shortens this label to "Share with caveats".

If the rating is "Needs revision", the review found specific errors, methodological issues or missing analyses. These should be addressed before sharing, and the required changes come in priority order.

The "Validation Report" holds the detail behind the rating. After Overall Assessment come Methodology Review, Issues Found (each rated High, Medium or Low), Calculation Spot-Checks (each metric marked verified or discrepancy found), Visualization Review, Suggested Improvements and Required Caveats for Stakeholders.

The review that precedes the rating covers the argument as well as the arithmetic. The skill asks whether conclusions rest on the data shown, whether alternative explanations are acknowledged, whether uncertainty is communicated appropriately, whether recommendations follow logically from findings, and whether confidence matches the strength of evidence.

For revision work, the skill tells Claude to make suggestions specific and actionable. They cover additional analyses that would strengthen the conclusions, caveats or limitations to note, better visualizations or framings for key points, and missing context that stakeholders would want.